A snippet copied from an old Windows wiki page is behind an odd failure at a radio station. The agent that renames and archives audio files normally asks a producer before running each command. This time the command was denied, and the producer was never asked.

The station uses self-hosted Claude Managed Agents with the `always_ask` permission policy. Under that policy, the server denies a `bash` call without a prompt when the command contains invisible or control characters, because some of those characters can hide text. Windows line endings and pasted non-breaking spaces are the likely culprits, and copied text like this snippet can carry either.

The fix is to have the agent write any invisible or control characters in the command as escape sequences. The developer can tell the agent to do so and have it issue the command again.